At a construction company, several freelancers can no longer get into Claude through the company login, while the primary owner signs in without trouble. Santiago, the systems administrator, wonders whether a setting changed.

Claude's Compliance API activity feed can confirm it:

```
GET /v1/compliance/activities?activity_types[]=org_idp_connection_updated
```

He looks for an `org_idp_connection_updated` record whose `action` is `sso_restricted_to_scim_directory_members_changed`. Only on such records is the optional boolean `sso_restricted_to_scim_directory_members` set. It says whether, after the change, sign-in with that identity provider connection is limited to the people its SCIM directory lists as active, apart from primary owners and parent organization owners. A value of `true` fits the symptom: the owner is exempt from the limit, and freelancers whom the directory does not list as active are subject to it.